Kristy Crabtree, global lead of technology for programs at the International Rescue Committee (IRC), explained why slow health data is a problem: health programs have a lot of seasonality, and windows for intervention close. "You might catch something, but it's too late to do anything about it," she said. Crabtree put the scale at close to 2000 healthcare facilities in sub-Saharan Africa with the same data problem. Anthropic's case study on the IRC's use of Claude Enterprise says that standardizing the data was never a realistic option.